**Q: If we unlink a GitHub account in Claude Code on the web, every scheduled task on its repositories gets switched off, doesn't it?**

Not every one, as of the Claude Code 2.1.334 changelog. Claude Code on the web changed unlinking a GitHub account so that it no longer turns off members' own scheduled tasks on that account's repositories. One group is still affected: scheduled tasks that run under Claude's agent identity are still turned off. Before you unlink, the distinction to check is whether a task is a member's own, which unlinking does not turn off, or one run under Claude's agent identity, which it does.